Seven tools make up the toolset of a meeting plugin in the Claude marketplace. Three have names beginning with "get": `get_identity`, `get_meeting_summary` and `get_meeting_transcript`. Two begin with "list": `list_teams` and `list_meetings`. The remaining pair are `find_person` and `search_meetings`. The plugin that supplies these tools to Claude is Fathom, listed on claude.com as "Fathom – Your Meeting Intelligence Layer".